The retail storefront in the anthropics/commerce-agents GitHub repository has built-in emoji tiles, which serve as the fallback for products that lack a picture. When a fictional ACME product has no image in `examples/retail/storefront-web/public/products/`, the storefront uses one of these tiles for it. According to the directory's `IMAGE-CREDITS.md`, the fallback is intentional. That file lists nine images, named from `AR-1002.webp` to `AR-2108.webp`, each matched to one product.